Users who query live deal, engagement and pipeline data inside Claude are meant to see only their own data, according to the Claude marketplace listing that offers this access. The listing attributes that limit to role-scoped permissions and OAuth 2.0, the measures by which it says the integration is secured. The integration it describes is Salesloft.